Cache read pricing in Claude prompt caching is set per model, so no single figure covers the whole lineup. A read (also called a hit) is a later request retrieving stored prompt content, and it costs between 0.025x and 0.1x the model's base input price. Four models sit at the bottom of that range with 0.025x. Claude Fable 5.2 and Claude Mythos 5.2 charge $0.20 per million tokens read, and Claude Fable 5.1 and Claude Mythos 5.1 charge $0.25.